**Which Agent SDK events make up a per-user audit trail?**

*We already attach end-user IDs to our Claude Agent SDK telemetry. Which events should I forward to our SIEM to see what the agent did for each person?*

With end-user identity attached through `OTEL_RESOURCE_ATTRIBUTES`, three kinds of events form a per-user audit trail that you can forward to a Security Information and Event Management (SIEM) platform:

- `tool_decision` and `tool_result` cover allowed and denied tool calls and their results, apart from some refused calls.
- `mcp_server_connection` covers MCP server connections and connection failures.
- `permission_mode_changed` covers permission mode changes made with `setPermissionMode()` or `set_permission_mode()`.

Because some refused calls fall outside the first pair, those two events are not a complete record of every refusal.